The week before Mother's Day, a flower delivery service receives many times its usual messages, plenty of them sent after midnight. Each year the owner recruits temporary agents, trains them for days, and still leaves the night hours uncovered.

The service's developer proposes a customer support chatbot built with Claude on Claude Platform, for two reasons. First, Claude can provide support at all hours without fatigue, whereas staffing human agents for continuous coverage can be costly and challenging. Second, Claude can handle sudden increases in query volume without the need to hire and train additional staff.

Anthropic lists both a 24/7 availability requirement and rapid scaling during peak periods as indicators for automating portions of support with Claude. The developer therefore routes overnight and holiday-week delivery questions to the chatbot.